# Worked example: a session inspector sidebar

A developer is writing a desktop client with the TypeScript Agent SDK and wants a sidebar that describes the running session. All of the data comes from read-style methods on the `Query` object returned by `query()`.

```typescript
import { query } from "@anthropic-ai/claude-agent-sdk";

async function inspect(q: ReturnType<typeof query>) {
  return {
    init: await q.initializationResult(),
    commands: await q.supportedCommands(),
    models: await q.supportedModels(),
    agents: await q.supportedAgents(),
    servers: await q.mcpServerStatus(),
    account: await q.accountInfo(),
    context: await q.getContextUsage(),
    readme: await q.readFile("README.md"),
  };
}
```

**Overview tab.** `init` holds the full initialization result: supported commands, models, account info and output style configuration. The narrower calls return models with display info, subagents as `AgentInfo[]` and server status as `McpServerStatus[]`. From Agent SDK v0.3.216, `commands` also tracks command changes made mid-session.

**Context tab.** `getContextUsage(opts?)` gives an `SDKControlGetContextUsageResponse` that splits context window usage by category, skill and tool. Left at the default `detail`, it includes what `/context` displays in an interactive session. Those numbers come from token-counting API requests that never show up in the message stream. Choosing a `detail` value, `'summary'` or `'full'`, takes SDK v0.3.257 or later.

**File tab.** `readFile()` (v0.2.121 or later) resolves `README.md` against `cwd` and reads at most 1 MB, unless `maxBytes` changes the cap, which cannot exceed 10 MB. Images call for `{ encoding: 'base64' }`. The tab shows a placeholder when the result is `null`, which covers denied permission, a missing file and transport errors.

**Widget tab.** To draw a tool's widget, the client calls `readMcpResource(serverName, uri)` for one MCP Apps `ui://` resource on a connected MCP server. The result is an `SDKControlMcpReadResourceResponse`. This method is alpha and requires v0.3.280 or later.